A test request is the way to check an MCP connector server name against Claude Opus 5.6. Send one using the name in question. If it fails, the resulting 400 error gives the naming rules. The check is for names outside the known safe pattern, since short names made of ASCII letters, digits, hyphens, and underscores, such as `example-mcp`, need no change.